**What credentials do I need to gather before embedding a Zoom meeting in a web page with the Meeting SDK?**

According to the Meeting SDK Web preflight runbook in the partner-built Zoom plugin for Claude, you need three groups of items. First come the Meeting SDK app credentials, which are the Client ID and Client Secret. Second is a Meeting SDK signature/JWT, and it is generated by your backend. Third are the meeting identifiers, namely `meetingNumber` and the password. A further credential, the ZAK, is listed for host start flows when needed, so it concerns starting a meeting as host. Confirming these is the runbook's second step, right after confirming the integration surface.